**The average score in a prompt eval**

The average score is the overall result of one run of a prompt evaluation (eval) workflow. After the grader, the component that rates Claude's responses, has scored all of them, the scores are averaged together. The result is an objective measurement of the prompt's performance. In the example from Claude Academy's course "Claude with Google Cloud's Vertex AI", three responses score 10, 4 and 9, which average to 7.66.